A product manager has just been given access to browser automation in Claude Code and is staring at an empty prompt, unsure whether special syntax is needed.

The Stagehand plugin is used by asking Claude to perform web tasks in plain language. Its marketplace listing gives five example prompts:

- "Go to https://news.ycombinator.com and summarize the top 5 stories"
- "Open my app at localhost:3000 and test the login flow"
- "Extract all product prices from this e-commerce page"
- "Fill out the contact form on example.com with my details"
- "Take a screenshot of the homepage and check if the hero banner is visible"

Each one is an ordinary sentence naming a page and a job. The examples span reading and summarizing, testing, data extraction, form filling, and visual checks, so she can adapt the last one to her own homepage.